Roughly 40-50% of an equity research report built with Anthropic's initiating-coverage skill comes from moving existing company research into Word and adding charts. No manual copy/paste is involved. The Read tool loads the Task 1 file `[Company]_Research_Document_[Date].md`, markdown headers such as `## Section Title` mark where each part begins, and Claude's DOCX skill handles the conversion and places the real image files. Task 5 of the skill calls this stage Phase B.